A portfolio manager named Dieter sees heavy bets against a company he follows. He has several numbers in mind, including the amount shorted and the borrowing cost, but he wants them interpreted as a set and not one at a time.

The ORTEX plugin for Claude includes a skill called `ortex-short-analysis` for this work. It is a methodology for reading short interest (how heavily a stock is shorted), short-squeeze risk, cost-to-borrow and securities-lending signals using ORTEX data. The plugin's marketplace listing says that its bundled analyst skill "shows Claude how to read short-selling signals together."

One occasion that the skill's description names is a user asking how heavily a stock is shorted. With the ORTEX plugin added to Claude, Dieter can put that question about his company, which is a use that `ortex-short-analysis` is meant for.